**Lower-tier gift for a Claude Max subscriber**

A lower-tier Claude gift subscription, when redeemed by a Max subscriber on the web, is converted to account credit. The credit reflects the gift value and is automatically applied to the subscriber's future invoices. This holds for web Max subscribers. Someone with an active subscription through the iOS App Store or Google Play Store cannot redeem a gift until that subscription ends.